**How do I show Claude a picture I've already uploaded, using Python?**

Upload the picture with the Claude Files API, which stores a file and returns an ID, then put that ID in an `image` content block of a Messages API request. The upload tuple holds the filename, content and content type. A text block beside the image carries your question. `client.files` needs no beta header, but it requires Python SDK 0.124.0 or later and isn't available on Amazon Bedrock or Google Vertex AI.

```python
import anthropic

client = anthropic.Anthropic()

image_file = client.files.upload(
    file=("photo.png", open("photo.png", "rb"), "image/png"),
)

response = client.messages.create(
    model="claude-opus-5-6",
    max_tokens=16000,
    messages=[{
        "role": "user",
        "content": [
            {"type": "text", "text": "What's in this image?"},
            {"type": "image", "source": {"type": "file", "file_id": image_file.id}}
        ]
    }],
)
```